`enforceAnthropicSignIn` is a sign-in key in a computer's managed settings for Claude Code, used with the Enterprise Admin Console, and it has two limits. First, it takes effect only when Claude Code is able to read the managed settings that contain it. Second, it depends on a key that names an organization: with neither `forceLoginOrgUUID` nor `allowedAdminConsoleOrgUUIDs` set, no session starts on a cloud provider or on a custom base URL.